**Troubleshooting: a role change with Update User does not go through**

Update User, `POST /v1/organizations/users/{user_id}` in the Claude API's beta organization reference, changes a member's organization role. When a call fails, these checks cover the documented constraints.

*The response is HTTP 403 with a specific code.* Look at `error.details.error_code` in the response body. The endpoint can return `sandbox_egress_restricted` there, with status 403. Besides that code, any of the Claude API's general HTTP errors can come back from this method, so not every failure will carry that value.

*You tried to make someone an admin.* In Console and API organizations the API will not assign `admin`. The roles open to you in that organization type are `user`, `developer`, `billing` and `claude_code_user`.

*You sent a role from the wrong organization type.* The `role` body parameter has five possible strings (`"billing"`, `"claude_code_user"`, `"developer"`, `"managed"`, `"user"`), yet acceptance depends on what kind of organization you are calling for. Sending `billing` for a Claude Enterprise organization, or `managed` for a Console or API organization, falls outside the accepted set.

*You set `managed` in Claude Enterprise without the extra scope.* Claude Enterprise organizations accept `user` and `managed`. A change to `managed` calls for `write:rbac_groups` as well as `write:members`; holding `write:members` alone does not meet the requirement.